# How early access worked for four Claude Platform launches

New Claude Platform capabilities have reached developers through different doors. Four launches from March and April 2026 show the range, from a header added to a request to an invitation.

**Access by beta header.** A beta header is a dated identifier included with a request to enable a capability. The advisor tool arrived in beta on April 9, 2026 with the header `advisor-tool-2026-03-01`. With it, a higher-intelligence advisor model guides a faster executor model mid-generation, so that long-horizon agentic work approaches advisor-solo quality while most tokens are produced at the executor's rates. A second case dates from March 30, 2026: the header `output-300k-2026-03-24` lifts the `max_tokens` cap to 300k on the Message Batches API for Claude Opus 4.6 and Claude Sonnet 4.6. That ceiling serves long-form content, structured data and large code generation in a single turn.

**Access by request.** On April 7, 2026, the Messages API opened on Amazon Bedrock as a research preview. Customers contacted their Anthropic account executive for access, and the region was `us-east-1`. The endpoint, Claude in Amazon Bedrock (`bedrock-mantle`), sits at `/anthropic/v1/messages`, accepts the same request shape as the first-party Claude API and runs on AWS-managed infrastructure with zero operator access. On April 16, 2026, Claude in Amazon Bedrock opened to all Bedrock customers.

**Access by invitation.** Claude Mythos Preview, also announced on April 7, 2026, was a gated research preview for defensive cybersecurity work under Project Glasswing, and access was invitation-only. The term "research preview" therefore covered two different arrangements on the same day: Bedrock access could be requested from an account executive, while Mythos Preview access required an invitation.